**Q: I was going through our attribution results and noticed a handful of opportunities with exactly the same created timestamp, plus some with no dollar amount. Does Claude do anything special with those when it runs Common Room's ROI skill?**

Both cases are covered. The roi-attribution skill in the partner-built Common Room plugin tells Claude to report opportunities with $0 or blank amounts separately.

It also has Claude compare created timestamps across opportunities. When several were created in the same second, the skill reads that as a bulk import or migration. This matters because an opportunity is labelled sourced only if a successful rep action came before its creation. For bulk-created records, the skill treats "created after the action" as weak evidence.